`topaz-video-upscale`, the Topaz upscaling model in QuickDesign, has three recommended uses according to the QuickDesign skill in the claude-plugins-community repository. The first is a final concatenated video whose resolution is too low for its delivery channel, for example a 1080p reel posted to a platform that prefers 4K masters. The second is older or lower-resolution source footage that needs cleaning up before it is published. The third is text-heavy or detail-heavy frames that need extra crispness.